**Q: I figured any Claude API key would work against `/v1/organizations`, so I grabbed my workspace's key. Why can't it get in?**

API keys scoped to a single workspace can't call the Admin API, which is what serves the `/v1/organizations` endpoints. It accepts three kinds of credential:

- An OAuth token with the `org:admin` scope
- An Admin API key (`sk-ant-admin01-...`)
- A personal or service account key that isn't scoped to one workspace

Only organization admins can create the first two, so if you aren't an admin in your Claude Console organization you can't make either one yourself. The two also differ in reach: an Admin API key covers everything except service accounts and workload identity federation.